**Further triggers for the compromise response, and the leaked-token alternative**

Claude Enterprise's MCP tunnel compromise response applies in these cases, in addition to exposed credentials:

* An intruder is suspected in a cluster or host that runs the tunnel stack. Respond for each tunnel that has an install there.
* An intruder is suspected in an Owner's account or session.
* Each install's certificate authority (CA) fingerprint was checked, and nobody can account for a CA or token on the tunnel.
* Revoking a leaked token failed twice.

When no compromise case applies at all, follow the procedure for responding to a leaked token instead.